A person chatting with Claude Opus 5.6, Opus 5.5, or Opus 5 may see a notice and find the reply labeled with a different, less capable model. The original request was flagged by a safety check, and Claude ran it again on that model without leaving the conversation. The notice and label appear when this occurs in the main conversation. This behavior is automatic model switching. In the Claude apps and Claude Code it is on by default from the first time one of those Opus models is chosen, while Claude API customers have to opt in and configure it.